A florist's developer wants three things from her assistant: a new routine for planning wedding orders, a custom display for bouquets, and the shop's own name and tone.

Claude Commerce Agents (anthropics/commerce-agents) has an extension point for each. A flow is a directory containing a `SKILL.md`, placed under either agent's `skills/` folder, so the wedding routine goes under `shopping-agent/skills/`. Domain UI is a `PresentationExtension`, and the example verticals ship seven of them that she can study. Identity comes from `brand_name`, `assistant_name` and `brand_voice`, which can be set on either the shopping or the merchant config. The brand name, for instance, is passed like this:

```python
from shopping_agent import ShoppingAgentConfig

config = ShoppingAgentConfig(brand_name="Your Store")
```